`client.beta().agents().versions().list(agent.id())` lists the versions of a Claude Managed Agents agent in the Java SDK's beta namespace. Adding `.autoPager()` lets a `for` loop go through all of them. Each item exposes `version()` and `updatedAt()`. An agent gains a version whenever an update changes it, so this listing shows the agent's history.

```java
for (var version : client.beta().agents().versions().list(agent.id()).autoPager()) {
    System.out.println("Version " + version.version() + ": " + version.updatedAt());
}
```